A real estate site generates listing descriptions with the Claude API, and finance has capped the spend per listing. While testing speed-ups, the developer sees one setup average just over the cap, by less than two identical runs of today's setup differ from each other.

The cost rule of a measured latency search, in which many changes are compared on an eval, covers this. The cost limit per task is applied to whole configurations, a configuration being one combination of model, effort and thinking. A cost per task that falls within the noise of the limit counts as within it, so this setup stays in. The search also picks a best result at "no more than today's cost", and that phrase gets the same reading: a cost within the noise of today's qualifies.